**`vN/results.jsonl` and `vN/summary.json`**

`vN/results.jsonl` holds the per-case rows for round N of eval hill-climbing on a Claude-powered app, and `vN/summary.json` holds that round's aggregate. Both come from a run of the complete eval set, with every case executed at the chosen rep count (the number of repetitions per case). Because each round covers the entire set in this way, any score in the history can be compared directly with any other.